Entra ID authentication for Claude in Microsoft Foundry is set up in three steps. Enable Microsoft Entra ID authentication on the Foundry resource, obtain an access token from Entra ID, and include the token with your request in this header:

```text
Authorization: Bearer {TOKEN}
```

The method lets you manage access through Azure role-based access control (RBAC) and integrate with your organization's identity management. API keys are the other authentication method that Foundry supports for Claude.